Workflow runs, each of which is one execution of a program that an agent wrote to run many other agents, can't serve a workload that requires HIPAA eligibility. They belong to dynamic workflows, a beta feature of Claude Managed Agents, and Managed Agents as a whole is listed as not eligible for HIPAA. That listing applies to all of the product's sub-features, so dynamic workflows have no separate HIPAA status of their own.